Two startup failures on a self-hosted Claude Managed Agents server with `store.backend: postgres` trace back to the key that encrypts stored credentials. One occurs when the key is missing and `store.allow_unencrypted_credentials` isn't `true`. The other occurs when the key was written into the YAML settings file, where it isn't permitted. Installs made with Docker Compose or Kubernetes already set the key. It consists of 32 random bytes encoded in base64, is called `store.credentials_encryption_key`, and is read from `CMA_STORE__CREDENTIALS_ENCRYPTION_KEY`.